# One sizing function, two directions: image sizing in the Claude Cookbook zoom tool

The Claude Cookbook zoom tool recipe (Python, published November 22, 2025) lets Claude request a magnified crop of an image. Its sizing rests on one function, `resized_size(width, height)`, which computes the size that Claude resizes an image to.

Claude measures images in visual tokens, one per 28x28-pixel patch. High-resolution-tier models such as `claude-fable-5` and `claude-sonnet-5` allow 2576 pixels per side and 4784 visual tokens, while standard-tier models allow 1568 pixels and 1568 tokens. An image inside both limits comes back from `resized_size()` unchanged. For an oversized image, the function runs a binary search along the long edge and returns the largest aspect-preserving size that fits.

**Shrinking before upload.** On either tier, the pixel coordinates Claude uses describe the image it saw, after any automatic server-side downscaling. Performing that resize on the client first makes those coordinates map 1:1 onto the image you hold:

```python
from PIL import Image as PILImage

def prepare_image(image: PILImage.Image) -> PILImage.Image:
    target = resized_size(image.width, image.height)
    if (image.width, image.height) == target:
        return image
    return image.resize(target, PILImage.Resampling.LANCZOS)
```

**Enlarging a crop.** A small crop already fits, so passing its real size to `resized_size()` would return it as is. The recipe inflates the dimensions far beyond the limits and lets the search come back down:

```python
def zoom_size(width: int, height: int) -> tuple[int, int]:
    return resized_size(width * 10_000, height * 10_000)
```

The result is the biggest aspect-preserving size the limits permit. Filling the budget matters because a crop drawn larger spreads each element inside it over more 28x28 patches, and that is what makes a tiny chart label legible to Claude.